Marcus, a litigation partner, is deciding whether to let his team send research questions through Claude, and he first wants to know what is searched and what comes back. The `cocounsel-legal:deep-research` skill in the CoCounsel Legal plugin describes the service behind it, Westlaw Deep Research. According to the skill, it searches Westlaw's database of caselaw, statutes, and administrative decisions. The output is a written research report that explains, analyzes, or synthesizes relevant authority.

On method, the skill calls Deep Research an agentic process that "mirrors the methodology of human researchers." In the skill's account, it uses Westlaw's proprietary tools to analyze, systematically, the content available on Westlaw and Practical Law. Marcus can therefore expect a written analysis drawn from those collections for his team to read.